**Connectivity, TLS, or routing?**

A developer finishes a Helm install on Kubernetes, tests `https://echo.<your-tunnel-domain>/mcp` (the tunneled URL of Anthropic's sample MCP server) in a Messages API request, and the test fails. Checking the pod logs of the `mcp-proxy` and `cloudflared` containers is one recommended step. The other is reading Anthropic's diagnostic help, which addresses problems with connectivity, with TLS, and with routing. That help is the Troubleshooting guide for MCP tunnels on Claude Platform, a research preview feature that is tried by requesting access.